A machine learning lead at a robotics startup is training the company's own language model rather than only using someone else's. She asks whether protection against manipulation can be developed during training instead of being left entirely to filters added later.

Anthropic's guide "Zero Trust for AI agents" speaks to this case directly. For organizations developing their own models, it says mitigation techniques like constitutional classifiers can also be applied during training. The result is specifically trained LLM guards that monitor both input and output, so they watch what goes into the model as well as what comes out.

The condition is part of the advice: this training-time option concerns teams building their own models. Constitutional classifiers also appear in the guide's Advanced tier for input sanitization, whose implementation uses AI-based classifiers trained on adversarial examples.